The FiftyOne plugin for Claude comes with 13 specialized skills, and these skills connect to the FiftyOne MCP Server. Through them a user can manage datasets, run model inference, evaluate predictions, find duplicates, visualize embeddings and develop custom plugins. The user drives all of this by writing requests in natural language. FiftyOne itself is Voxel51's open-source platform for datasets and computer vision models.